# Scenario: Two Writers Run `/brand-review`

Two writers use Anthropic's Marketing plugin to check a draft. Both type the same slash command, which reviews content against a brand's voice, style guide and messaging pillars, and both paste their text after it:

```
> /brand-review
[paste your draft content]
```

The first writer's brand style guide is configured in local settings. For that case, the plugin's README says Claude checks the content against voice, tone, terminology and messaging pillars.

The second writer has configured nothing. Here the README describes two possible responses: Claude asks about the brand's guidelines, or it provides a generic review for clarity, consistency and professionalism.

What separates the two outcomes is a local settings file. Users of the plugin can record three things in it: brand voice, style guide and target personas. Once these are in place, commands like `/brand-review` and `/draft-content`, the plugin's drafting command, can apply the brand standards automatically, with no prompt each time.

Both writers also have the plugin's skills, each of which covers one marketing subject. The `brand-voice` skill takes in brand voice documentation, voice attributes, tone adaptation, style guide enforcement and terminology management. Where the question turns from a company's own messaging to that of its rivals, the subject belongs to the `competitive-analysis` skill, which covers competitive research methodology, messaging comparison, content gap analysis, positioning and battlecard creation.